**Q: How does Terraform show the geographic settings of an Anthropic Workspace? I also saw `["unrestricted"]` in the output and wasn't sure what it meant.**

The `anthropic_workspaces` data source of the Anthropic Terraform provider puts them under `items.data_residency`, which has three read-only attributes. The list `allowed_inference_geos` holds the permitted inference geo values. The API value "unrestricted" means that all geos are allowed, and Terraform shows it as the one-element list `["unrestricted"]`, which is what you saw. The string `default_inference_geo` is the inference geo applied when requests omit the parameter, and its available values are "global" and "us". Finally, `workspace_geo` is the geographic region for workspace data storage. Its available value is "us", and it is immutable after the Workspace is created.